A SharedArrayBuffer error is one of the web-specific issues listed in the Zoom plugin's Meeting SDK troubleshooting guide. Its possible cause is missing headers, and the solution is to add COOP/COEP headers. The same table covers a component that does not render: the Zoom Meeting SDK for web may have been given the wrong container, so the developer should check the `zoomAppRoot` element.